A product owner at an education company asks which model sits behind each of the company's agents and how each one is configured. The developer who takes the question wants a single place to read it from.

That place is `items.model` in the `anthropic_beta_agents` data source of the Anthropic Terraform provider. It is the model identifier and configuration for a Claude Managed Agents agent, with four read-only attributes. `id` is the model that powers the agent. `effort` is how hard Claude works on each inference call. `inference_geo` is the geographic region for model inference, and `speed` is the inference speed mode.

```hcl
data "anthropic_beta_agents" "all" {}

output "agent_models" {
  value = {
    for a in data.anthropic_beta_agents.all.items :
    a.id => a.model.id
  }
}
```

The model's `model.id` is a separate attribute from the agent's own top-level `id`.